The batch endpoints of Zoom AI Services Scribe each pair an HTTP method and path with an operation ID. The Zoom plugin's Scribe API reference, in Anthropic's knowledge-work-plugins repository, lists these five:

```
POST   /aiservices/scribe/jobs                submitBatchAsr
GET    /aiservices/scribe/jobs                listBatchJobs
GET    /aiservices/scribe/jobs/{jobId}        getBatchJobStatus
DELETE /aiservices/scribe/jobs/{jobId}        cancelBatchJob
GET    /aiservices/scribe/jobs/{jobId}/files  listBatchJobFiles
```

Two of them act on the job collection, and three address a single job through `{jobId}` in the path. All of the paths are relative to the base URL `https://api.zoom.us/v2`.